**The `srt` sandboxing script on your own workers**

The `srt` sandboxing script, when used by your own workers for self-hosted Claude Managed Agents, could let sandbox code read the environment key. Set up the script and its policy afresh from the documentation in the new release's archive, and only then replace the environment key. A related exposure is a server API key kept in a worker's environment variable, which agents can read. Take it off the worker first, and afterward replace both that key and your environment keys. Either case can be fixed before you upgrade.